**Declaring a hosted plugin marketplace in Claude Desktop JSON configuration**

To describe a hosted `marketplace.json` in a local file or bootstrap remote configuration, Claude Desktop v1.32352.0 (2026-08-17) showed an object with four fields, for a feature then in beta. The manifest address went in `url`, its SHA-256 digest in `manifestSha256`, the credential choice in `credentialKind`, and the literal `url` in `source`. That object was an element of the `marketplaces` array inside `plugins`.

```json
{"plugins": {"marketplaces": [{
  "source": "url",
  "url": "<string>",
  "manifestSha256": "<string>",
  "credentialKind": "<anonymous|userGit|credentialHelper|inferenceCredential>"
}]}}
```